**Design note: two levels of error logging for Claude API calls in Go**

This note proposes a normal level and a debug level for reporting failed calls made with the Anthropic Go SDK.

**Normal level.** One line of `err.Error()` is enough for routine logs. When the API returned an error status, that text already includes the status code and any request ID. A request ID identifies the call when troubleshooting with Anthropic support, and the SDK reads it from the response headers.

**Structured fields.** To index failures without parsing text, the code extracts the typed error. It declares a variable of type `*anthropic.Error` and passes its address to `errors.As`. A true result means that the Claude API replied with a non-success status. The variable then exposes `RequestID` and `StatusCode`, along with the `*http.Request`, the `*http.Response` and the error body's JSON.

**Debug level.** The typed error can also reproduce the exchange. `DumpRequest(true)` yields the serialized HTTP request and `DumpResponse(true)` yields the serialized HTTP response, and each is converted with `string(...)` before printing.

```go
func report(err error, debug bool) {
	println(err.Error())

	var apierr *anthropic.Error
	if !errors.As(err, &apierr) {
		return // the error did not come from the API
	}
	println("Request ID:", apierr.RequestID)
	if debug {
		println(string(apierr.DumpRequest(true)))
		println(string(apierr.DumpResponse(true)))
	}
}
```

**Rationale.** The dumps sit behind a flag because a full request and response are much longer than a one-line message. The early return is needed because the dump methods and the `RequestID` field belong to `*anthropic.Error`, and errors from outside the API have different types.